**Q: A teammate told me I have to install Helm before the Kubernetes MCP Server will work at all. Is that true? I'm new to this and only have minikube running.**

No, Helm is optional. The Kubernetes MCP Server's listing in the Claude plugin marketplace names three things you must have and one you may add:

1. kubectl installed and in your PATH.
2. A valid kubeconfig file with contexts configured.
3. Access to a Kubernetes cluster configured for kubectl, such as minikube, Rancher Desktop or GKE.
4. Optionally, Helm v3 installed and in your PATH.

Your minikube cluster is one of the examples the listing gives, so it qualifies as long as it is configured for kubectl. If you do add Helm later, the version the listing specifies is v3, and it needs to be in your PATH just as kubectl does.